# How Claude Code work moves between a terminal and the cloud

A cloud session is a Claude Code session that runs on cloud infrastructure instead of your own machine. Cloud sessions are available on Pro, Max, Ultra, and Team plans, and to Enterprise users whose seat includes Claude Code. Moving work between a terminal and the cloud requires the Claude Code CLI, signed in to the same claude.ai account. A cloud session persists when you close your laptop, and you can monitor it from anywhere, including the Claude mobile app.

**Starting work in the cloud.** The `--cloud` flag followed by a task description creates a new cloud session on claude.ai for the current repository. Every such command produces its own session, which runs independently of the others, so two commands give you two tasks in parallel:

```bash
claude --cloud "Fix the flaky test in auth.spec.ts"
claude --cloud "Update the API documentation"
```

**Messaging a session that exists.** Combined with `-p` and a session ID or claude.ai/code URL, the same flag creates nothing new. It queues a message into the session you named:

```bash
claude -p "your message" --cloud <session-id>
```

**Bringing work home.** The `--teleport` flag pulls a cloud session into your terminal so you can continue locally. When a session completes, teleporting is one of two ways forward, and the other is creating a pull request from claude.ai/code.

**The direction the CLI lacks.** Handoff from the CLI is one-way. You can pull a cloud session down, but you can't push a terminal session that is already underway up to the cloud. The Desktop app has a route for its own sessions: a local session in the Code tab goes to the cloud when you select **Continue in cloud** in the session menu.